**`slab-manifest/` only ever grows. Bug?**

*EFS, customer-owned S3 bucket, default setup files.*

No, it's expected. Anthropic's software never deletes objects under `slab-manifest/`, so they build up. It's one of three kinds of leftovers in an Enterprise Frontier Safeguards (EFS, beta) Amazon S3 bucket that no lifecycle rule in the setup files deletes. The other two are:

* **`slab/`:** Anthropic looks through each day's objects for only a limited number of days. Whatever it hasn't deleted by then stays.
* **`media/`:** Interrupted or repeated writes can leave objects that Anthropic no longer tracks. They remain encrypted. A monthly cleanup looks for them but can leave them in place.

Leave all of them untouched while a workspace uses the bucket.